Global dictionaries for mailboxes, counters and logs have piled up in Diego's agent prototype, and leftovers from one run leak into the next. The Python recipe "Multi-agent teams under latency pressure and budgets" in the Claude Cookbook keeps one run's shared state in a single in-memory object, the `Hub` class:

```python
class Hub:
    def __init__(self):
        self.inbox: dict[str, list[dict]] = defaultdict(list)
        self.event: dict[str, asyncio.Event] = defaultdict(asyncio.Event)
        self.status: dict[str, str] = {}
        self.usage: dict[str, Counter] = defaultdict(Counter)
        self.log: list[dict] = []
        self._ids = itertools.count(1)

    def register(self, name: str) -> str:
        self.status[name] = "active"
        return name

    def new_helper_name(self) -> str:
        return self.register(f"helper{next(self._ids)}")
```

Every agent has an inbox, an `asyncio.Event` and a status. `usage` holds per-agent counts of task-tool calls, and `log` holds every agent's progress entries. Helpers get sequential names such as `helper1` and `helper2` from `new_helper_name`, which also registers them as active.